**The beta added to anthropic-sdk-java on 2025-08-12**

On 2025-08-12 Anthropic's Java SDK gained one new entry among its betas, shipped as version 2.5.0. The date inside the identifier, 2025-08-07, is five days earlier than the SDK release, so the two dates should not be confused. The full identifier of the beta is `context-1m-2025-08-07`.